A market-research agent on Claude Sonnet 5.6 works in two phases, gathering and then summarising, with different tools for each. For phase two the developer creates a fresh beta tool runner and hands it the phase-one conversation, and the request comes back as a 400. A new runner is a valid way to change tools: in SDK releases that ship the message thread helper, on platforms that support threads, the runner defaults to a message thread, a beta server-held conversation whose `system` and `tools` are fixed. The trouble is the carried-over history. On models such as Claude Sonnet 5.6 and Claude Opus 5.6, a change to `system` or `tools` invalidates earlier `thinking` and `redacted_thinking` blocks, which can cause the 400. Leaving every such block out of the conversation sent avoids the error, and Claude Sonnet 5.6 continues without that earlier reasoning.